**Who is OpenRouter, and why did it come up in Anthropic's structured outputs launch?**

OpenRouter was the customer spotlighted in Anthropic's November 14, 2025 announcement of structured outputs, the Claude Developer Platform feature that makes API responses match specified JSON schemas or tool definitions. According to that announcement, OpenRouter gives more than 4 million developers ("4M+") access to all major AI models through a single, unified interface. The spotlight included a comment from the company's COO, Chris Clark, who said Anthropic's structured outputs close a real gap for developers.